"Is this hook finished or still in beta?" asks the tech lead of a community-theater box-office system. The team wants shared logging around its Claude calls. A simple seat-question bot is nearly done, and a season-planning agent is on the roadmap.

The hook is Anthropic SDK middleware, which runs code before each request and after each response, and its status depends on the API being called. For the Messages API, which the seat bot uses, it is Available with all models on every supported platform, among them the Claude API, Amazon Bedrock and Microsoft Foundry.

For Managed Agents, the planned basis of the season planner, it is in Beta. That support covers all models on the Claude API, Claude Platform on AWS and Claude Models on Google Cloud (Anthropic managed). It sees the SDK client's calls to the Managed Agents API, but not the model calls inside the agent's loop.